**`claude --continue` and `claude --resume`**

`claude --continue` resumes the most recent Claude Code session, and `claude --resume` opens a list of sessions to pick from. Both are run from the terminal:

```
claude --continue
claude --resume
```

Claude Code stores sessions locally, and it keeps them per project directory.